**We're choosing a model for a long-running assistant and want to append system instructions mid-chat. Is Opus 4.8 too old for that? What about Haiku?**

Both `claude-opus-4-8` and `claude-haiku-5-5` are supported. Mid-conversation system messages, meaning `role: "system"` entries appended to `messages` in the Claude Messages API, work on these models:

- Fable: `claude-fable-5-2`, `claude-fable-5-1`, `claude-fable-5`
- Mythos: `claude-mythos-5-2`, `claude-mythos-5-1`, `claude-mythos-5`
- Opus: `claude-opus-5-6`, `claude-opus-5-5`, `claude-opus-5`, `claude-opus-4-8`
- Sonnet: `claude-sonnet-5-6`, `claude-sonnet-5-5`
- Haiku: `claude-haiku-5-5`

If you end up on a model that doesn't support the feature, you have two choices: migrate to a supported model, or put the instruction in the top-level `system` field, where editing it mid-session invalidates the prompt cache for what follows.